An escape-room company already runs a scheduled job whose opening events include a system-level note about tone. Its developer copies that same list into the code that starts an on-demand hint agent when players press a button, and the request is rejected.

The two lists share a name but differ in what they take. In Claude Managed Agents (beta), `initial_events` on a scheduled deployment accept `system.message`. The `initial_events` of a session, the agent instance created within an environment, do not. A session can be seeded only with `user.message` and `user.define_outcome`, and one invalid event rejects the whole create request.

The developer removes the `system.message` from the session's list. To change the system configuration for one session, the `agent` argument has an overrides form: `type: "agent_with_overrides"` with the agent's `id` and a `system` value for that session.